**How should I structure roles for everyone plus engineers?**

*We want basics for the whole company and extras for engineering on Claude Enterprise. Do I need to duplicate the basics in the engineering role?*

Duplication isn't necessary. Custom roles are additive by design, which supports layering: a base role covers common features, and additional roles add specific capabilities and admin permissions.

For example, assign a "Standard Access" role with web search and memory to an "All Users" group. Then assign a "Developer" role with Cowork and Claude Code to an "Engineering" group. A member of both groups gets all four capabilities: web search, memory, Cowork, and Claude Code. The features must be enabled at the organization level for the roles to grant them.